**Q: Where does the ELA plan from `k12-lesson-differentiation` tell me what mistakes to watch for? I teach third grade, if that changes anything.**

It comes right after the Tier Design table, which compares the below, at and above groups. The `k12-lesson-differentiation` skill adds one note-style `callout` block there for misconceptions or common errors. It gives the error pattern and a teacher prompt, in at most 2 sentences for each tier that needs one.

Your grade does matter. For K–5 only, and only where applicable, the plan adds a second note-style `callout` carrying the foundational literacy flag. That flag warns that comprehension scaffolds will not close the gap for students who cannot read the text aloud fluently.